Suppose an orchestrator built on the Messages API receives tool results and then sends a system message that records which option was chosen, or that passes the work along with a note. Before that orchestrator points at `claude-opus-5-6`, it needs one change: add an introductory line. The step applies to Claude Opus 5.6 migrations from every starting model, Opus or Sonnet, and it covers both decisions and handoff notes that are delivered this way.